On a food truck with patchy mobile coverage, a menu-description tool needs two different messages: "no signal, try later" and "the service turned this request down." Right now it shows one generic failure for both.

The Anthropic TypeScript SDK (`@anthropic-ai/sdk`) throws a subclass of `Anthropic.APIError` in both cases: when it cannot reach the Claude API, and when the API answers with a 4xx or 5xx status. The error's `status` and `headers` properties tell them apart. They hold the response's status and headers, and both are `undefined` when no response came back, so headers are read with optional chaining.

```typescript
try {
  await client.messages.create({
    max_tokens: 1024,
    messages: [{ role: "user", content: "Describe our brisket taco" }],
    model: "claude-opus-5-6"
  });
} catch (err) {
  if (err instanceof Anthropic.APIError) {
    console.log(err.status); // undefined if there was no response
    console.log(err.headers?.get("retry-after"));
  }
}
```